Sometimes a summary request sent alongside a running Claude API conversation returns without a summary. The right response is to remove nothing and carry on with every message still in the history. The attempt is treated as a failure, and since nothing is pending any longer, a new compaction request may be started. In background compaction (beta), an application recognizes this case by reading the response's `stop_reason`, which holds something other than `"compaction"`.